If a Claude feature is unavailable in an account that belongs to an organization's Team or Enterprise plan, one possible reason is that the organization chose to limit it. Deciding which Claude services and features members can reach is the organization's call on these plans. This control over functionality is part of how Claude for Work, the name covering Team and Enterprise plans, operates.